# Decision guide: picking a Claude Code model alias

A model alias in Claude Code is a short name, such as `opus`, that selects a model without an exact version number. Match the alias to the work in front of you.

**Most coding, or any complex job with many steps.** Begin with `opus`, the recommended starting point. The `best` alias uses the same model, so switching from `opus` to `best` gives you nothing different.

**A lighter task with a clear scope.** Choose `sonnet`.

**A simple task.** Choose `haiku`, the fast and efficient model.

**Work too large for a single sitting.** Choose `fable`. Claude Fable models are the most capable models in Claude Code, and setting a goal keeps Fable working toward an outcome. You have to select Fable yourself, because no plan or provider makes a Fable model the account-type default.

**Opus for planning, Sonnet for carrying out the plan.** Choose `opusplan`. This special mode uses `opus` during plan mode and switches to `sonnet` for execution.

**A long session that needs a 1 million token context window.** Check which version your alias resolves to before adding a suffix. `sonnet[1m]` provides the 1M window when `sonnet` resolves to Sonnet 4.6, and `opus[1m]` provides it for Opus in long sessions. Neither suffix has any effect on a model whose 1M window is native, which means Sonnet 5 or later for `sonnet` and Opus 4.7 or later for `opus`.

**Going back to the account's choice.** Pass `default` to the `--model` flag or the `/model` command to revert to the runtime default for your account.